"Make a presentation about our hiring plans" was all Devon, an HR lead, typed into Claude, and the result felt generic. It could have belonged to any company.

Claude Slides, which builds slide decks from a conversation with Claude, produces a better deck the more context it has. Devon should begin by saying what the deck is for and who will read it, then supply two kinds of material:

- **Information:** attached files, such as a memo or meeting notes, or the name of the project or connected tool where they're kept.
- **Design:** a past deck he likes, attached to the message, or the name of his design system.

A stronger request reads: "This deck asks department heads to approve next year's hiring plan. Use the attached memo and meeting notes, and follow the look of the attached deck from March."